A law-school clinic's rollout script applies one standard configuration to every listed conversation. It succeeds on the channels but fails on a three-person chat, where a supervisor earlier attached an add-on that should now come off.

The chat is a Slack group direct message, and the Claude Tag API (beta, Claude Enterprise organizations only) permits little there. It returns `400` for a setup request when the group direct message isn't set up, for settings sent in either a setup request or an update, for attaching a Claude Tag Bundle, and for removing the conversation.

Two requests go through. A setup request with no settings object, for one that is already set up, returns `200` as a read would. Detaching a Bundle that a person attached is allowed, so the supervisor's Bundle can be detached through the API. The script should skip the configuration step for this chat and run only the detach.